# Design Note: Matching Error Codes Inside a Claude API Stream

**Context.** A writing assistant streams text from `claude-opus-5-6` with the latest Anthropic Python SDK. It should show its own messages for an overloaded API and for the monthly spend cap, even when the error arrives as an error event, meaning an error delivered inside a stream that has already started.

**Decision.** Catch the general type and compare values. All error events surface as `APIStatusError` in Python, so a class named after one code doesn't catch them.

```python
import anthropic

client = anthropic.Anthropic()

try:
    with client.messages.stream(
        model="claude-opus-5-6",
        max_tokens=1024,
        messages=[{"role": "user", "content": "Draft an intro."}],
    ) as stream:
        for text in stream.text_stream:
            print(text, end="", flush=True)
except anthropic.APIStatusError as e:
    if e.type == "overloaded_error":
        print("\nOverloaded:", e.api_message)
    elif e.error_code == "enforced_spend_limit_reached":
        print("\nSpend cap reached")
    else:
        raise
```

An event can carry an error code but doesn't have to. Anything unmatched is re-raised.

**Adding codes.** `ErrorDetails` in the API reference lists every code, and a method's doc comment lists the class or constant for each code it can return. Namespaces might differ between codes, so search the SDK's code by class name.

**Other languages.** The pairs of general type and code accessor are `APIError` with `errorCode` (TypeScript), `AnthropicSseException` with `ErrorCode` (C#), `SseException` with `errorCode().orElse(null)` (Java), `APIStatusException` with `getErrorCode()` (PHP), `*anthropic.Error` with `ErrorCode()` (Go), and `StreamError::Event` with `error_code()` (Rust). In place of the string, Go compares with `anthropic.ErrorCodeEnforcedSpendLimitReached`, Rust with `ErrorCode::EnforcedSpendLimitReached`, and Ruby with `:enforced_spend_limit_reached`.